A survey-analysis agent forwards respondents' free-text answers to a sentiment-scoring service. The developer never said where the service's key may be inserted, and later sent an update with only `{"header": true}`, believing that this closed off request bodies.

It did not. In Claude Managed Agents (beta), creating a vault environment variable credential without `injection_location` enables both header and body injection, and an update changes only the fields it sends. Body injection is still on. Both fields should always be stated:

```json
{"header": true, "body": false}
```

This matters because request bodies are often built from content the agent reads, such as those survey answers, so a key in a body is more exposed. The developer should first confirm that the service reads the key from a header. Header-only injection also has a limit: code can still use the key on every host that the credential allows.